An IT administrator at a logistics firm is filling in the Zoom Marketplace settings for a chat app that a developer handed over, and he has reached the field asking where Zoom should send events. He is about to paste only the server's base address. The Rivet getting-started pattern in the Zoom plugin, from Anthropic's knowledge-work-plugins repository, lists this under its required Marketplace wiring: the endpoint URL added to the event subscription must carry the `/zoom/events` suffix. So he appends `/zoom/events` to the address of the server that runs the Zoom Rivet `TeamChatClient`, the app that subscribes to events such as `chat_message.sent`, and saves that full URL in the event subscription.